**What to put in the host's `settings.json` before a runner update**

The model, sandbox hosts, folders and allow rules that sessions depend on should be written into `settings.json` on the host, with each folder given as a full path. Admins of a Claude Code self-hosted runner were told to finish this ahead of updating to 2.1.339, the release of December 7, 2026. It concerns runners that use one particular option, whose change was marked as breaking:

```
--trust-workspace false
```